When an AI agent works with your credentials and its knowledge matches your own, it is acting as an extension of you instead of under a separate identity. Claude Academy, in its course Building Effective Human-Agent Teams, labels this kind of agent a single-player agent and sets it apart from multiplayer agents, which carry their own identity and credentials.